**How do we actually end the plan and delete the organization?**

*I'm an Owner. Everyone is on Claude Desktop with our cloud provider now. Can I shut down our Claude Enterprise organization myself?*

Not by yourself, and there is a step to take first. Before you close anything, confirm with your Anthropic account team which domain and SSO settings your new Claude Desktop on 3P deployment (Claude Desktop on a third-party provider) still relies on. Then talk to them about ending the plan.

Deleting the organization is a request to Anthropic Support, and the Primary Owner must be the one to send it. If some users still need Claude Enterprise, for example for the mobile apps, keep those seats and shrink the organization instead of closing it.